Someone running a company in the Arfiti finance system may want a payroll calculator or a VAT declaration of their own for a particular country. The Arfiti plugin for Claude lets them design such a country plugin, which works with their Arfiti company over the same connector. The command for this is /author-country-plugin.